An IT administrator at a university has been asking department heads to email him the identifiers of their claude.ai projects so he can label each one by faculty. Replies trickle in, and many are missing.

The project tag endpoints (beta) need project IDs, and for a classic project's ID, or for many IDs at once, three sources exist. The first is **Export CSV** on the spend by project or tag page under **Organization settings** in claude.ai. The second is the Claude Enterprise Analytics API, where the ID is in `project_id`. The third is List projects in the Compliance API, where the ID is in `id`.

They differ in coverage: the CSV lists projects with spend, the Analytics API lists projects with activity, and the Compliance API lists every project. He picks whichever matches his access and stops sending emails.